**Q: `claude plugin eval` says my plugin "cannot be evaluated where sessions load it". Fix?**

You have two routes. This Claude Code error means the plugin came from a marketplace added from a local path, and no session could load it from there now.

To repair the marketplace, list your marketplaces in the shell and fix whatever the error message names:

```bash
claude plugin marketplace list
```

The repair might be restoring the marketplace directory, or putting the plugin's entry back in the marketplace's catalog.

If you only want to test the plugin's source, leave the marketplace out of it. Pass the plugin's directory as the target instead of its installed name:

```bash
claude plugin eval ./plugins/formatter
```